A 60 MB request to the Messages API would have exceeded the old 32 MB ceiling, but it fits under the 128 MB ceiling that has applied since October 28, 2026. The same 128 MB figure holds for the Token Counting API. This limit is called the maximum request size, and the higher value applies on the first-party Claude API.